**Commands in Claude Code**

Claude Code is controlled from inside a running session through commands, which are short names that begin with a slash. They offer a fast route to common actions such as switching models, managing permissions, clearing context or running a workflow.

The command menu is the way to discover them. Typing `/` displays the commands available to you, and adding letters after the slash narrows the list. A few commands are kept out of the menu until their full name has been typed.

Position matters when you issue a command. Claude Code recognizes a command only when it opens the message, and whatever text comes after the command name is passed along as its arguments. In the line below, `/code-review` is the command and `high 1234` is its argument text:

```
/code-review high 1234
```

Three kinds of command ship with Claude Code:

- **Built-in commands** make up the majority. Their behavior is coded into the CLI.
- **Bundled skills** are prompts handed to Claude, and they work the same way as skills you write yourself.
- **Bundled dynamic workflows** fan work out across many subagents and run in the background. Subagents are what Claude delegates side tasks to.

To extend the set with commands of your own, write skills.

Two people running Claude Code will not necessarily see the same menu. Which commands appear depends on platform, plan and environment. `/upgrade`, for instance, is absent on Enterprise plans.